Support for `inference_geo`, the Claude API parameter for choosing where inference runs, begins with Claude 4.6. Earlier models, such as Claude Opus 4.5 and Claude Haiku 4.5, don't support it. They do not ignore it either: a request to one of them that includes the parameter returns a 400 error. These earlier models always use standard pricing, so the 1.1x multiplier for US-only inference never applies to them.